Picture a job that is halfway through paging the memories in a Claude Managed Agents memory store with `GET /v1/memory_stores/{memory_store_id}/memories` when its code moves to the beta header added on July 2, 2026. The job has to begin again at page one, because cursors issued without that header are invalid with it. Its `order` and `order_by` values also stop mattering, since the server supplies its own stable ordering. The header behind both effects is `agent-memory-2026-07-22`.